Item 8 is where a 10-K keeps its financial statements, while a 10-Q keeps them in Item 1. A three-statement model takes its income statement from the Consolidated Statements of Operations, also extracts the Consolidated Balance Sheets and Consolidated Statements of Cash Flows, and turns to the Notes to Financial Statements for schedule details. These directions are Step 3 of `references/sec-filings.md`, the SEC filings reference of the 3-statement-model skill in the model-builder plugin of Anthropic's anthropics/financial-services repository.